**The three-way match in the ap-processor skill**

Anthropic's small-business plugin, kept in the GitHub repository anthropics/knowledge-work-plugins, includes a skill named ap-processor that checks vendor bills. Its central check is the three-way match, which sets three documents side by side. The purchase order (PO) records what was ordered and at what price. The receiving ticket or packing slip records what actually showed up. The vendor bill records what is being charged. When all three agree within tolerance, the match is clean, and the bill needs no attention beyond a glance.

Tolerance is the amount of disagreement allowed before a bill is flagged. The skill instructs Claude to ask the owner for these limits once and to remember the answer. If the owner has no policy, four defaults apply. Price variance is flagged above 2% or USD 25 per line, whichever is larger. Quantity variance is flagged for any overage at all. Freight and fuel surcharges that are not on the PO are flagged above USD 50. Total variance is flagged above 1% of PO value.

Price gets some room in these defaults and quantity gets none, and the skill calls that asymmetry deliberate. Its reasoning is that being billed for more units than arrived is theft or error every time, whereas a small price move is often just the market.

One of the three documents is frequently absent, since many small businesses do not issue POs. The skill states that "Absence of a PO is not an exception" and has Claude note the gap and move on. A missing PO counts as a problem only when the owner has said that they require POs above a dollar threshold.